# Questions and answers: administering Claude Tag federated agent access

With federated agent access, Claude Tag identifies itself to your systems by a short-lived signed token, and no long-lived credential for those systems is stored with Anthropic. These are questions that admins ask about running it.

**Can any admin create a federated connection?**
No. Making the connection in the console takes either an organization Owner or an admin with full Claude Tag management permission.

**Who sets up the system that accepts the token?**
Your own cloud or gateway administrator. For a gateway it is the gateway operator, for AWS or Google Cloud it is your IAM administrator, and for an authorization server it is that server's operator. They take the values to configure from the setup page for their connection type.

**Can one connection sit in several bundles?**
A bundle holds connections and sets where they apply. Adding a gateway to more than one bundle is allowed. An AWS role or an authorization server is limited to a single bundle.

**Where are a connection's allowed hosts changed?**
In the **Edit connection** dialog. To reach it, open the connector on the **Claude's connectors** tab, find the connection in the **Access from** table, and choose **Edit** from its **⋮** menu.

**How is a connection taken out of its bundle?**
Through the **Bundles** tab. Open the bundle that holds the connection, look under **What's in it**, open the connection's **⋮** menu, and select **Remove credential**. Clicking **Delete** confirms the removal.